A data engineer at an insurance broker maintains the company's internal reporting system. Each week someone sends him screenshots of Claude usage, and he retypes the numbers so they appear beside other software costs.

The Claude Enterprise Analytics API replaces the retyping. It brings the same analytics found in the Claude Enterprise account into an organization's own tools as data. It provides activity for each member by day. In beta, it also provides usage and cost by day, product, model, or group, which is the part he would use to line up Claude costs with other software costs. He can't set up access alone: only the organization's Primary Owner can turn on the Analytics API and create the key. His first step is to ask that person to do both.